A recruiter has approved 25 people from a preview list, but the list showed only names, titles, companies and locations. He needs email addresses before any outreach can go out, and asks how they get filled in.

That job is enrichment, the first half of step 5 in the `sequence-load` skill of the Apollo plugin for Claude Code and Cowork. The skill sends approved leads to the tool `mcp__claude_ai_Apollo_MCP__apollo_people_bulk_match`, in batches of up to 10 per call. For each person it passes `first_name`, `last_name` and `domain`, and it sets `reveal_personal_emails` to `true`.

Since a call holds at most 10 people, his 25 leads need at least three calls. Only leads he has approved are enriched, because the skill first asks for confirmation and states how many Apollo credits enrichment will consume. The enriched people are then turned into Apollo contacts.